**When the auto mode countdown runs out**

The countdown in Claude Code auto mode is a two-minute limit on a prompt that can appear after the classifier, the model that reviews Claude's actions, blocks three times in a row. If the time runs out, Claude Code blocks the action and Claude keeps working. To let Claude retry, approve the action on the **Recently blocked** tab in `/permissions`. Outside Code Mode, the next prompt in that run of blocks waits until you answer.